**Tools for finding and booking flights and rooms with Claude**

Booking a hotel or a flight from a Claude conversation relies on named tools supplied by a plugin. On the hotel side, `resolve_hotel_city`, `get_hotel_results`, `get_hotel_details` and `present_hotel_options` sit alongside `book_hotel`, `get_hotel_booking` and `cancel_hotel_booking`. For air travel, the names are `find_airports`, `search_flights`, `search_flights_flexible_dates`, `get_flight_results`, `get_flight_details`, `present_flight_options`, `book_flight` and `get_flight_booking`. All of them belong to LetsFG, a travel plugin in the Claude marketplace.